# Reading three header rewrites line by line: Ruby, Python and PHP

The Anthropic SDK releases for Claude API version `2026-10-21` send the API key as `Authorization: Bearer <key>`. When a gateway expects `X-Api-Key`, the Ruby, Python and PHP SDKs solve the problem by rewriting each outgoing request.

**Ruby** uses a middleware lambda with a guard:

```ruby
send_x_api_key = lambda do |req, nxt|
  next nxt.call(req) unless req.headers["authorization"] == "Bearer #{api_key}"
  nxt.call(req.with(headers: {**req.headers.except("authorization"), "x-api-key" => api_key}))
end

client = Anthropic::Client.new(api_key: api_key, middleware: send_x_api_key)
```

The guard matters because of redirects. The Ruby SDK strips `Authorization` when it follows a redirect to a different origin, and a move from `http` to `https` on one host counts as such a redirect. The key now lives in that header, so it disappears there too. The guard passes such a request along untouched.

**Python** makes the same comparison in an `auth` function, which runs on every request, including retries:

```python
import httpx2
from anthropic import Anthropic, DefaultHttpxClient


def send_x_api_key(request: httpx2.Request) -> httpx2.Request:
    if request.headers.get("Authorization") == f"Bearer {api_key}":
        del request.headers["Authorization"]
        request.headers["X-Api-Key"] = api_key
    return request


client = Anthropic(api_key=api_key, http_client=DefaultHttpxClient(auth=send_x_api_key))
```

`AsyncAnthropic` accepts it through `DefaultAsyncHttpxClient(auth=send_x_api_key)`.

**PHP** registers a middleware in `requestOptions`:

```php
use Anthropic\Client;
use Psr\Http\Message\RequestInterface;
use Psr\Http\Message\ResponseInterface;

$sendXApiKey = fn (RequestInterface $request, callable $next): ResponseInterface => $next(
    $request->withoutHeader('Authorization')->withHeader('X-Api-Key', $apiKey)
);

$client = new Client(apiKey: $apiKey, requestOptions: ['middleware' => [$sendXApiKey]]);
```

The client's `extraHeaders` is the wrong tool in PHP. Request-level `extraHeaders` replace the client-level ones, and every `$client->beta` endpoint that needs a beta header has its own.